After a click on a `claude-cli://` deep link, Claude Code signals that the text in the input box came from outside the session. It does so with a warning line placed under the input box, and two actions make that line go away: sending the prompt or clearing it. The warning's exact wording is `Prompt from an external link`.